**Controlling team member access to Claude at GitLab**

Controlling team member access to Claude was part of GitLab's internal rollout of Claude for Work across a variety of functions. That control became easier and more secure, and the process was greatly streamlined, because of certain product features, Anthropic's case study of GitLab reports. The example it gives of such a feature is single sign-on, abbreviated SSO.